**An MCP tool call denied with no policy shown (Managed Agents, beta)**

If an agent in a Claude Managed Agents session names an MCP tool that is not enabled there, the server refuses the call before applying any permission policy, and `evaluated_permission` is `deny`. A pre-policy refusal like this is the only case in which an `agent.mcp_tool_use` event lacks `evaluation`, the field that identifies the policy behind the decision. Older events do not count as an exception: one recorded before `evaluation` existed is read as `always_ask` when its permission is `ask` and as `always_allow` when its permission is `allow`.